**We're A/B testing `claude-opus-5-6` against `claude-sonnet-5-6` and assign the model per request. Will prompt caching survive that?**

Not within a conversation that flips between the two. Claude's prompt cache is per-model, so what one model cached isn't available when the next turn goes to the other. With cache diagnostics turned on (the Claude API feature that compares a request against the one identified by `previous_message_id`), such a turn reports `cache_miss_reason.type` as `model_changed`, meaning `model` differs from the previous request.

Routers and fallbacks that swap the model mid-conversation trigger the same result. Assign your test arm when the conversation starts, and keep that one `model` value for every turn of the cached conversation.